**Reading base64 image data from a deployment's initial user message**

When a Claude Managed Agents deployment's initial user message carries an image as base64, two values describe it: the encoded image data and a MIME type such as "image/webp", "image/gif", "image/jpeg" or "image/png". The Anthropic Terraform provider, installed as `anthropics/anthropic`, reports the first as `data` and the second as `media_type`. Both are read-only Strings, and both sit under `initial_events.user_message.content.image.source.base64` in the `anthropic_beta_deployment` data source.

```text
initial_events.user_message.content.image.source.base64.data
initial_events.user_message.content.image.source.base64.media_type
```